**Five assumptions that fail against the Claude Managed Agents memory API**

Habits from other APIs can mislead developers who work with memory stores, the workspace-scoped persistent memory of Claude Managed Agents (beta, `anthropic-beta: agent-memory-2026-07-22`). A store holds memories, each a text document at a `path`.

**"Creating at an existing path replaces the document."** It leaves the document alone. `POST /v1/memory_stores/{memory_store_id}/memories` (`memories.create`) responds with `409` `memory_path_conflict_error` and points to the occupant through `conflicting_memory_id`.

**"Edits go through `PATCH` or `PUT`."** UpdateMemory is `POST /v1/memory_stores/{memory_store_id}/memories/{memory_id}`. Supply `path` to rename, `content` to rewrite, or both to do the two in one request.

**"Delete accepts the same hash guard as update."** The `precondition` object belongs to UpdateMemory alone. `DELETE /v1/memory_stores/{memory_store_id}/memories/{memory_id}` (DeleteMemory) takes its optional content hash under the name `expected_content_sha256`.

**"Archiving a store is a pause that can be lifted later."** No unarchive operation exists, which makes `POST /v1/memory_stores/{memory_store_id}/archive` (ArchiveMemoryStore) permanent. It is also distinct from DeleteMemoryStore, the other way to retire a store, which is `DELETE /v1/memory_stores/{memory_store_id}`.

**"An archived store is completely frozen."** Archiving blocks two things: writing to the store and attaching it to new sessions. Three things stay available through the API: reads, deletes and redaction, which is the clearing of content from a stored memory version.